**Scope of Anthropic's commercial data training policy**

Anthropic's commercial data training policy, which says that inputs and outputs are not used for model training by default, is stated for commercial products such as Claude for Work and the Anthropic API. It does not describe the consumer products. Claude Free, Pro and Max are addressed in a separate Anthropic Privacy Center article, which also covers accounts on those plans when they use Claude Code. The commercial default itself has an exception for users who explicitly report feedback or bugs or otherwise allow their data to be used.